`ant auth print-credentials --access-token` appears in the Claude docs' cURL samples that use CLI sign-in. Those samples send this header:

```http
Authorization: Bearer $(ant auth print-credentials --access-token)
```

To run one with a Developer API key instead, set the `ANTHROPIC_API_KEY` environment variable to the key and rewrite the header:

```http
Authorization: Bearer $ANTHROPIC_API_KEY
```

If the key is scoped to the organization, a Claude API sample must name a workspace as well.